**One customer's notes appear in another customer's session**

Marcus builds a bookkeeping assistant on the Claude Agent SDK and serves a dozen small shops from one container. A bakery owner reports that the assistant mentioned invoicing conventions that belong to a bicycle shop.

The SDK's default behavior can produce this. The Agent SDK reads settings and `CLAUDE.md` memory files from the filesystem. When several tenants, meaning separate customers, share a container, those files can leak one tenant's context into another tenant's session.

Marcus has to isolate tenants explicitly. He passes `settingSources: []` in TypeScript (`setting_sources=[]` in Python), sets `CLAUDE_CODE_DISABLE_AUTO_MEMORY=1` in `env`, points `CLAUDE_CONFIG_DIR` at a per-tenant directory, and passes a per-tenant `cwd` on every `query()` call. He also applies per-tenant egress rules at his proxy, and separates storage per tenant if he uses a `SessionStore`.